**Q: I'm building a Windows bot with the Zoom Meeting SDK and want the raw audio and video. Does my bot have to be the meeting host for that?**

No, being host is only one of the ways in. The Windows Meeting SDK reference in the partner-built Zoom plugin, part of Anthropic's knowledge-work-plugins repository, says raw data access requires one of four things:

1. Host status
2. Co-host status
3. Recording permission from the host
4. A recording token (`app_privilege_token`)

Any single one meets the requirement. A bot that is neither host nor co-host can qualify through recording permission that the host grants, or through the token. The token has its own field, `app_privilege_token`, in the `JoinParam4WithoutLogin` structure, where it is described as the app privilege token for raw data.